Suppose a request asks to remove three permissions from an RBAC (role-based access control) custom role, and the role is already missing one of them. The Claude Compliance API feed at `GET /v1/compliance/activities` still shows three removal entries, one for every permission named in the request. This behavior keeps the audit record complete when a request is retried. The entries have the type `rbac_role_permission_removed`, and an auditor reading one cannot conclude from it alone that the role actually had that permission beforehand.